Turning Claude Code's `sandbox.network.allowAllUnixSockets` to `true` opens more than Unix sockets. On Linux and WSL2, sandboxed commands can also connect to VM sockets, which use the `AF_VSOCK` address family. On WSL2 specifically, the setting reopens the interop socket that launches Windows binaries such as `cmd.exe` and `powershell.exe`. The default is `false`.